`installed_plugins.json` and `cache/` both live under `~/.claude/plugins/`, and they divide the job of storing installed Claude Code plugins. The JSON file is the record: it lists each install along with its `scope`, `installPath`, and `version`. The `cache/` directory holds the actual plugin files. Both belong to the fetched stage of plugin loading, after settings declare a plugin and before a session loads it.